Annotation artifacts, label leakage and answerability from memory are three shortcuts that let a model pass an eval of a Claude application without doing the intended work. An annotation artifact is a surface pattern, such as question length, keywords or option order, that yields a good score on its own. Label leakage means the model can see the expected answer or a near-paraphrase of it. Answerability from memory means parametric recall, what the model already knows, stands in for the retrieval or tool use that the case was meant to test.